**Can people with Gmail addresses join a Claude Team plan?**

*I had to use my business email to create our Claude Team account, so I assume our freelancers with @gmail.com addresses are out of luck?*

They aren't. The business email requirement applies to the person who creates the Claude Team or Enterprise account. For other members, public domains such as @gmail.com, @yahoo.com and @hotmail.com can be added as allowed domains.

An Owner can add one after the account is created, as long as the organization isn't using domain capture. Click "Add or edit domains" under Domains, enter the domain in the "Update organization email domains" modal, click "+", and then click "Save."